When you add a GitHub marketplace to Claude Code using the `owner/repo` shorthand, as in `/plugin marketplace add anthropics/claude-plugins-official`, the protocol depends on your machine. If a GitHub SSH key appears to be set up, Claude Code tries SSH first by default and switches to HTTPS should that clone fail. To leave SSH out of the process, set the environment variable `CLAUDE_CODE_PLUGIN_PREFER_HTTPS=1`.